Growers in a farm cooperative ask an agent to analyze a season of soil readings. The analysis tool is slow, and growers want answers to follow-up questions while it runs. The agent is built on Claude Managed Agents.

Async tools for Claude Managed Agents launched in beta on December 9, 2026. With them, the agent can keep working and respond to messages while its tool calls run. The developer turns them on when creating a session by setting this field:

```json
"async_tools": {"type": "enabled"}
```

The setting isn't a drop-in change. Async tools change how the client answers tool calls, so the developer should read up on async tools in Claude Managed Agents first and review the client's tool-handling code before enabling them for the growers' sessions.